An outside lawyer who handles pay disputes receives an email from a client containing a single dollar figure for unpaid overtime. She cannot tell which inputs produced it, so she cannot check it.

The wage-hour-qa skill, from the employment-legal plugin in Anthropic's claude-for-legal repository, addresses this with the instruction "Show your math." It tells Claude to print the formula and the inputs of a back-pay calculation explicitly, because a number without the formula is not usable by a wage-and-hour lawyer. The block it prescribes starts with the FLSA regular rate, which is straight-time wages plus non-discretionary bonuses plus other non-excluded compensation, divided by total hours worked:

```
Regular rate    = (straight-time wages + non-discretionary bonuses + other non-excluded comp) ÷ total hours worked
OT premium owed = 0.5 × regular rate × OT hours    [if straight time already paid for OT hours]
                = 1.5 × regular rate × OT hours    [if OT hours were unpaid]
```